Before adding a second client, a newly independent lawyer asks whether work for one could draw on the other's files. In Anthropic's claude-for-legal product-legal plugin, each engagement is a matter with its own folder under `matters/`, and one setting governs reading between them: the `Cross-matter context:` flag in the practice-level CLAUDE.md, the plugin's practice profile. The flag is `off` by default.

The plugin's matter-workspace skill states the rule: when the flag is off, a skill working in matter A "never reads" files in `matters/B/` for any other `B`. It calls this "the confidentiality guarantee the setting exists to provide." Under that rule, work in `acme-msa-2026` reads nothing from `matters/zenith-renewal/`. The lawyer needs matter workspaces enabled, since they are off by default, and can leave the flag as it is.